**Our SSH server listens on 2222. How do I say that in a link that opens Claude Desktop?**

Add the `ssh_port` parameter to the `claude://code/new` link. Its value is a port number from 1 to 65535, so 2222 is valid:

```text
claude://code/new?ssh_host=build.example.com&ssh_port=2222
```

The port is optional. Of the four parameters that a Claude Desktop SSH link takes (`ssh_host`, `ssh_port`, `ssh_folder` and `q`), only `ssh_host` has to be present. The link opens Desktop's page for starting a new Claude Code session on that host, and Desktop asks the user to confirm before it selects the connection. It needs Claude Desktop v2.110.0 or later.